**Deleting, editing or inspecting one Zoom role**

Once a role's ID is known, an integration can delete that role, edit its information or read its information through the Zoom Accounts API, always on the path containing `roleId`.

```http
DELETE https://api.zoom.us/v2/roles/{roleId}
PATCH https://api.zoom.us/v2/roles/{roleId}
GET https://api.zoom.us/v2/roles/{roleId}
```

The rest-api skill of the partner-built Zoom plugin (knowledge-work-plugins repository) records the deletion as `deleteRole`, the edit as `updateRole` and the read as `getRoleInformation`.